Noor, a technical writer, wants a prompt she typed an hour ago in Claude Code, but she works on several repositories and doesn't want to wade through matches from all of them. She runs Claude Code with fullscreen rendering.

In that mode, `Ctrl+R` opens a history search dialog instead of the inline search. Inside it, Ctrl+S triggers `historySearch:cycleScope`, an action in the `HistorySearch` keybinding context that cycles the scope between session, project and everywhere. She presses it until the scope is the session and finds her prompt. `Enter` or `Tab` then places the highlighted match in the prompt input, and `Esc` cancels.

The scope action takes effect only in fullscreen rendering. In the classic renderer, the inline search covers prompts from all projects, and `historySearch:cycleScope` has no effect there.